Claude for M365 is the family of Claude add-ins for Microsoft 365 apps, and Claude for Word is one of them. It offers a curated subset of the Claude models, chosen because they work best for Office tasks, so the list in the add-in can be shorter than the one in Claude.ai. An organization's model access settings apply as well, and a model appears only if the user's role permits it. Connections through Amazon Bedrock, Google Cloud Vertex AI, Microsoft Foundry, or an LLM gateway take their models from that platform and the admin's configuration instead.